# How to install the Ruby language server for Claude Code's ruby-lsp plugin

The ruby-lsp plugin is a Ruby language server for Claude Code that provides code intelligence and analysis. It lives in the `plugins/ruby-lsp` folder of anthropics/claude-plugins-official, the GitHub repository that holds Anthropic's own plugins for Claude. The steps below follow the plugin's README.

**Step 1: Confirm the Ruby version.** The plugin requires Ruby 3.0 or later, so check that the machine meets this minimum before going further.

**Step 2: Install the language server as a gem.** A gem is a Ruby package, and the README marks this route as the recommended one. It takes a single command:

```bash
gem install ruby-lsp
```

**Step 2, alternative: Install through Bundler.** Bundler is the Ruby tool that installs the gems listed in a project's Gemfile. To take this route in place of the direct install, first add one line to the Gemfile, which puts the gem in the development group:

```ruby
gem 'ruby-lsp', group: :development
```

With the line saved, run Bundler:

```bash
bundle install
```

The two routes are alternatives, and both use the same gem name, `ruby-lsp`. The direct route needs no file edit, while the Bundler route needs a Gemfile change followed by a command. Ruby 3.0 or later is listed as the plugin's requirement without reference to either method.